**Q: I have Promptfoo results in a pandas DataFrame with provider, prompt and score columns. What's a quick way to tell which model won?**

Follow the Python approach in the July 2024 Claude Cookbook guide "Retrieval augmented generation", where each provider is a model being compared. Group by provider and prompt, take the mean score, and unstack so that each prompt becomes a column. Fill NaN with 0, then average across prompts. `idxmax()` and `idxmin()` on the `Average` column give the best and worst providers.

```python
result = df.groupby(["provider", "prompt"])["score"].mean().unstack()
result = result.fillna(0)
result["Average"] = result.mean(axis=1)

best_provider = result["Average"].idxmax()
worst_provider = result["Average"].idxmin()
```

Because `fillna(0)` runs first, a provider and prompt pair with no mean score counts as 0 in that provider's average.